**Zoom `recording.*` and `user.*` webhook events**

`recording.completed` is the Zoom webhook event indicating that a cloud recording is ready, and `recording.transcript_completed` indicates that a transcript is ready. Three user events cover changes to users: `user.created`, `user.updated` and `user.deleted`, sent when a user is created, updated or deleted. The webhook server example in the partner-built Zoom plugin includes these five among its common event types, next to the meeting events.